A summarization prompt of your own can be supplied to compaction on demand, the beta Claude API feature that has Claude summarize older turns when the application asks. The custom prompt replaces the default prompt; it isn't added on top of it. The reason to write one is a default summary that drops something a later turn needs.